**Questions and answers about Order by Cash App**

*What is Order by Cash App?*
It is a plugin in the Claude marketplace on claude.com. The listing says that it "brings local food ordering into Claude," letting people find local food spots and place an order by way of a conversation.

*Does the plugin stop at restaurant discovery?*
No. Finding nearby restaurants is the first of four activities that the listing describes. The other three are comparing menus, customizing the order and checking out, and all four happen in the conversation with Claude.

*How many tools does the listing name, and which concern menus?*
It names seven tools. Three have "menu" or "menus" in the name: `get-single-menu`, `get-single-menu-view` and `get-multiple-menus`.

*What are the other four?*
They are `discover-nearby-restaurants`, `get-restaurant-ordering-view`, `create-cart` and `app_create-cart`. The two cart tools have nearly the same name and are listed separately; the difference in spelling is the `app_` prefix on one of them.

*Where is the plugin found?*
Its page is claude.com/marketplace/plugins/cash-app, which shows the tagline "Discover local food spots and order with a conversation" and a link labeled "Add to Claude."